After an afternoon of experiments, a mobile app developer finally gets the answer she wanted from Claude. Her next problem is reproducing that exact call inside her app without guessing which settings she used.

She ran her experiments in Playground, the Claude Console tool previously called Workbench, so the call is already in front of her. Each run in Playground shows the full SDK request and the API response. According to Anthropic, this is why what works in Playground carries straight into a user's code. She looks at the run that gave the good answer, takes the SDK request displayed for it, and puts that request in her app. The API response shown for the same run gives her something to compare her app's result against.